**Q: I excluded `git *` from the sandbox in Claude Code. Cloning into `vendor/lib` runs unsandboxed, but cloning into `~/tools` doesn't. Bug?**

That's the expected behavior. Regardless of `sandbox.excludedCommands` entries, which name commands to run outside the Bash sandbox, Claude Code can keep these git commands sandboxed depending on their path arguments:

* `git clone`
* `git init`
* `git worktree add`
* `git worktree move`
* `git bundle create`

The trigger is a path argument that is absolute, starts with `~`, or contains a `..` segment. Under a `git *` entry, `git clone <url> vendor/lib` runs outside the sandbox, while `git clone <url> ~/tools` stays sandboxed. A clone writes a whole tree of files, possibly executable ones, wherever its destination path points.